**Q: My plugin's `name` is unique, but I'd like the display name to be just the name of the famous product it connects to. I don't own that brand. Does the Claude plugin directory look at display names at all?**

It does. The developer portal checks three values in `plugin.json`: the name, `displayName`, and `author.name`. If any of them could be mistaken for an existing plugin, publisher, connector, or well-known brand that isn't yours, the plugin is held for a reviewer. The finding carries one of these titles:

- **Name matches a known brand**
- **Name may be confused with an existing listing**
- **Publisher name may be confused with another**, used for `author.name`

The report marks it **Policy hold**. You can still submit, but an Anthropic reviewer reads the held version before it can go live.